**Q: My guess is that the S&P Global earnings preview skill takes next fiscal year's annual consensus EPS as its NTM number. Is that how it works?**

It does not use a single annual figure. The earnings-preview-single skill in the S&P Global plugin (anthropics/financial-services repository) builds NTM (Next Twelve Months) EPS from quarterly estimates. For the subject company and each selected peer, Claude calls `get_consensus_estimates_from_identifiers` with `period_type="quarterly"` and `num_periods_forward=4`. The call returns consensus mean EPS estimates for the next 4 quarters, and those four values are summed to compute NTM EPS. The call as recorded for ticker D in the skill's example data is:

```
get_consensus_estimates_from_identifiers(identifier='D',period_type='quarterly',num_periods_forward=4)
```